**Q: I'm not much of a hiker, and mostly I just want a pleasant walk near home. My impression is that AllTrails in Claude covers casual outings too, not only big treks. Have I got that right?**

You have, going by how AllTrails is presented. Its listing in the Claude marketplace says: "From local walks to bucket-list adventures, AllTrails helps you discover new places and connect with the outdoors." A short walk close to home sits at one end of that stated range, and a once-in-a-lifetime trip sits at the other. The two purposes that the listing names, discovering new places and connecting with the outdoors, apply across the whole range. AllTrails is an outdoor exploration platform, and its plugin lets you look for an outing directly in Claude.